**One thinking setting for a head-to-head model trial**

A genealogy site is comparing two Claude models on puzzles such as "Could these two parish records be the same man?" One model reasons on its own, and the other answers straight away unless told to reason, so the developer worries that the trial needs two request templates.

A single template is enough. On the Messages API, adaptive thinking lets Claude decide for each request whether to reason first and for how long. Setting `thinking` to `{"type": "adaptive"}` turns it on, and that setting works both for models that think by default and for models that think only when asked. In the Python SDK:

```python
response = client.messages.create(
    model="claude-opus-5-6",
    max_tokens=16000,
    thinking={"type": "adaptive"},
    messages=[{"role": "user", "content": prompt}],
)
```

For the other half of the trial, the developer swaps `model` for another model that supports adaptive thinking.